**I pasted the QuickDesign URL into claude.ai and got "Connector failed to authorize". What went wrong?**

Your browser probably blocked the authorization popup or third-party cookies. That is the likely cause given in the troubleshooting table of the QuickDesign skill in the anthropics/claude-plugins-community repository. When you add QuickDesign's remote MCP server (`https://app.quickdesign.io/api/mcp`) as a custom connector, claude.ai opens a popup to `my.quickdesign.io/mcp/authorize`, where you log in to QuickDesign and choose Allow or Deny on the OAuth consent screen. The skill lists two fixes: allow popups for claude.ai, or try the setup in an Incognito window. It also notes that browser extensions sometimes block third-party cookies, which is its reason for suggesting one attempt in a private window.